**Porting guide: replacing a homemade Claude API client with the Anthropic Go SDK**

A team that wrapped `net/http` by hand usually has helper code for failures. The list below maps four such helpers to their equivalents in the Anthropic Go SDK.

**1. The function that printed the wire traffic.** After `errors.As` matches an `*anthropic.Error`, the type used for non-success API statuses, two methods serialize the HTTP exchange:

```go
var apierr *anthropic.Error
if errors.As(err, &apierr) {
	println(string(apierr.DumpRequest(true)))  // HTTP request
	println(string(apierr.DumpResponse(true))) // HTTP response
}
```

**2. The "network is down" check.** Keep it as a separate branch. A failed connection didn't come from the API, so it isn't an `*anthropic.Error`. Search for a `*url.Error` with `errors.As`, and note that a `*net.OpError` might be wrapped inside it.

**3. The table of retryable statuses.** Remove it, because the SDK makes this decision. For `client.Messages.New()` and most other methods, the status isn't the final word: a response with `x-should-retry` set to `true` or `false` is handled according to that header. Certain create methods use stricter rules to avoid duplicate resources.

**4. The `attempts` argument on individual calls.** Replace it with a request option placed after the params, which overrides the client's default for that call alone:

```go
_, err := client.Messages.New(
	context.TODO(),
	anthropic.MessageNewParams{
		Model:     anthropic.ModelClaudeOpus5_6,
		MaxTokens: 1024,
		Messages: []anthropic.MessageParam{
			anthropic.NewUserMessage(anthropic.NewTextBlock("Name a prime number.")),
		},
	},
	option.WithMaxRetries(5),
)
```